`shared/chain-seams.md` is a guide in Anthropic's Small Business plugin, kept in the GitHub repository anthropics/knowledge-work-plugins. It documents defects that surface only when a command, meaning a chain of steps in which skills pass results along, runs end to end. None of these defects exist inside any single skill. The file's argument is that "a chain is not its steps" but the joins between them, and that the wrong answers live at those joins, which it calls seams.